# How to work with memory stores, memories and versions in Python

These steps use the beta memory methods of the Anthropic Python SDK. A memory store is the parent resource. Memories and memory versions both sit under a store. In the code, `client` is the SDK client, and each `*_params` dictionary stands for a method's request parameters.

**1. Create or find a store.** Call `client.beta.memory_stores.create(**params)`, which posts to `/v1/memory_stores`, or browse existing stores with `list(**params)`, a GET on that path returning `SyncPageCursor[BetaManagedAgentsMemoryStore]`. With an ID in hand, `retrieve(memory_store_id)` (GET) and `update(memory_store_id, **params)` (POST) address `/v1/memory_stores/{memory_store_id}`. Create, retrieve and update each yield a `BetaManagedAgentsMemoryStore`.

**2. Add a memory.** `memories.create(memory_store_id, **params)` posts to `/v1/memory_stores/{memory_store_id}/memories` and returns a `BetaManagedAgentsMemory`. Listing that path with `memories.list(memory_store_id, **params)` (GET) gives `SyncPageCursor[BetaManagedAgentsMemoryListItem]`.

**3. Read, change or remove one memory.** `retrieve` (GET), `update` (POST) and `delete` (DELETE) share the signature `(memory_id, *, memory_store_id, **params)` and the path `/v1/memory_stores/{memory_store_id}/memories/{memory_id}`. Pass the store ID by keyword. The first two return a `BetaManagedAgentsMemory`, and `delete` returns a `BetaManagedAgentsDeletedMemory`.

**4. Look at versions.** `memory_versions.list(memory_store_id, **params)` sends GET to `/v1/memory_stores/{memory_store_id}/memory_versions` and returns `SyncPageCursor[BetaManagedAgentsMemoryVersion]`. For a single `BetaManagedAgentsMemoryVersion`, use `memory_versions.retrieve(memory_version_id, *, memory_store_id, **params)`, a GET with `/{memory_version_id}` appended to that path.

```python
stores = client.beta.memory_stores

memory = stores.memories.create(memory_store_id, **create_params)
memory = stores.memories.update(
    memory_id, memory_store_id=memory_store_id, **update_params
)
versions = stores.memory_versions.list(memory_store_id)
version = stores.memory_versions.retrieve(
    memory_version_id, memory_store_id=memory_store_id
)
```